When Claude calls a CRM search tool hosted on an MCP server, an Inference hooks AI security server (Claude Enterprise only) sees the arguments, the `third_party` category, the toolset name, and the server's address. Here `verified_origin` is `true`, meaning Anthropic connects to that server itself:

```json
{"type": "tool_use", "id": "toolu_01GhIjKlMnOpQrStUvWxYzAb", "tool_name": "crm_search", "input": {"query": "accounts renewing in Q4"}, "tool_info": {"type": "third_party", "toolset_name": "crm", "origin": "https://mcp.crm.example.com", "verified_origin": true}}
```

This structure is the `tool_use` block, one of which appears for each call listed in a tool call frame.